"Not supported" on a provider platform leaves two paths for a Claude feature: use the first-party Claude API surface, or take a different approach to the problem. This applies to Amazon Bedrock, Google Cloud Vertex AI, Microsoft Foundry and Claude Platform on AWS alike, so availability should be checked before any code for the platform is written. Message threads, a beta feature, illustrate it: they are not supported on Bedrock or Vertex AI.